A podcast producer wants a running log of who said what during remote interviews, plus a signal when captioning turns on or off. Her recorder joins sessions with the Zoom Video SDK for Linux.

Two callbacks cover this, as shown in the Zoom plugin's video-sdk/linux skill. Transcribed text arrives in `onLiveTranscriptionMsgInfoReceived`, whose `ILiveTranscriptionMessageInfo*` argument gives the speaker through `getSpeakerName()` and the words through `getMessageContent()`. Changes in state arrive separately in `onLiveTranscriptionStatus`, which reports `ZoomVideoSDKLiveTranscription_Status_Start` or `_Stop`.

```cpp
virtual void onLiveTranscriptionMsgInfoReceived(ILiveTranscriptionMessageInfo* info) override {
    const char* speaker = info->getSpeakerName();
    const char* content = info->getMessageContent();
    printf("[%s]: %s\n", speaker, content);
}

virtual void onLiveTranscriptionStatus(ZoomVideoSDKLiveTranscriptionStatus status) override {
    // ZoomVideoSDKLiveTranscription_Status_Start or _Stop
}
```

The first override prints each message with the speaker's name in brackets, which gives her the log.